**Which field to read for a deleted document's ID (Claude Compliance API)**

Code that needs the ID of a project document just deleted through the Claude Compliance API should read `claude_project_document_id`. The delete response also contains a string field called `id` that always carries an identical value, but that field is marked deprecated in favor of `claude_project_document_id`. Both appear on the `DocumentDeleteResponse` object.